**What the `session.budget_reached` webhook delivers**

In Claude Managed Agents (beta header `managed-agents-2026-04-01`), the `session.budget_reached` webhook fires once when a session hits the cap of its budget, the maximum list cost set for that session. The payload names the session. With that, a supervisor process can choose between two outcomes: raise the cap through `sessions.update`, which lets the session resume its interrupted turn on its own, or let the session stay paused.